**What Claude Fable 5 is built for**

Claude Fable 5 is aimed at problems that earlier models could not handle because they were too complex, ran too long, or were too ambiguous. It is particularly effective on end-to-end work of the size that would occupy a person for hours, days, or weeks. Simple tasks are still handled reliably, but an evaluation made up only of them tends to understate the model's range. The teams with the best outcomes point it at their hardest unsolved problems.

Three of its gains over Claude Opus 4.8 bear directly on that kind of work. The first is long-horizon autonomy: Claude Fable 5 stays productive over extended periods and completes goal-directed runs lasting several days, retaining its instructions well across long and complex tasks. The second is first-shot correctness. When a problem is complex but well specified, the model is more likely to get it right on the first attempt, and early testers reported building systems in one pass that used to need days of iteration. The third is handling ambiguity: given a complex request with several threads and asked to work out the next steps, Claude Fable 5 performs well.

Work on this scale takes time, and turns on Claude Fable 5 are longer by default. At higher effort settings (effort being the control that trades intelligence against latency and cost), one request on a hard task can last many minutes. That is most likely when the model has to collect context, build something, and verify its own result. An autonomous run can continue for hours. Teams find this one of the biggest changes when they adjust to the model.